Tomasz, treasurer of a regional restaurant group, wants to know whether the business is ahead of where it stood at the same point last year, counting everything since January. A single month would not answer that, and neither would a full year.

The `/financial-statements` command in Anthropic's finance plugin (knowledge-work-plugins repository) sets both the span and the comparison through its `period-type` argument, which takes four values:

- `monthly` produces a single-month P&L compared with the prior month and the prior-year month.
- `quarterly` produces a quarter P&L compared with the prior quarter and the prior-year quarter.
- `annual` produces a full-year P&L compared with the prior year.
- `ytd` produces a year-to-date P&L compared with prior-year YTD.

P&L means profit and loss statement. Tomasz chooses `ytd` in the form `/financial-statements <period-type> <period>`, and has a qualified financial professional review the statement before it is used in reporting.